**A partner company invited me to one of their Claude Docs documents. Can I get Claude to help me with it even though it isn't mine?**

Yes. If you were invited to a doc made with Claude Docs, you can ask Claude to work on it with you. Click "Start chat" at the top of the doc. After you've started one, the same button reads "Chat."

Two details matter. Claude can do some of what your access allows, so the access level you were given (Viewer, Commenter, or Editor) sets the outer limit. Also, what Claude reads in the doc becomes part of a chat in your own account. Email invitations to artifacts, docs included, are in beta.